**Custom connector in Claude Tag**

A custom connector is how an admin connects Claude Tag to a service that isn't in the **Add a connector** list. It works for any service with an HTTP API. To open the form, go to **Organization settings > Claude Tag** (`claude.ai/admin-settings/claude-tag`). Under **Claude's access**, select the **Claude's connectors** tab and click **Add**. The **Custom connector** option is at the bottom of the list.